**Q: claude-for-manufacturing dataset: which data problems stop a total outright?**

Two of them. Most missing-data situations in the claude-for-manufacturing plugin's consolidated dataset contract are marked "Degrades", meaning the skill reading the dataset carries on with a stated limitation. Two situations block totals instead.

The first is a `join_status` of `duplicate`. It blocks any total that includes the duplicated key, and the skill surfaces both rows. On `production_output`, for instance, two rows for the same work order, shift and production day are a duplicate key, while the same work order on another shift is not.

The second is an `integrity_flags` value of `mixed_sign`. That flag blocks any total of the quantities for the affected record type.